# Support thread: session waits forever after an MCP tool call (Claude Managed Agents, TypeScript)

**Question.** My loop handles `agent.custom_tool_use` and works for my own tools. After the agent calls an MCP tool, I get `session.status_idle` with stop reason `requires_action`, and nothing else arrives.

**Answer.** An idle status with `requires_action` means the session is waiting on your client. Staying on the stream is correct, because the loop should exit only when `event.stop_reason.type !== "requires_action"`. What is missing is your reply.

Built-in tools arrive as `agent.tool_use` and MCP tools as `agent.mcp_tool_use`, and a custom-tool branch sees neither. When such an event has `evaluated_permission === "ask"`, the call is paused for your decision. Add this branch, where `approve()` is your own function:

```typescript
case "agent.tool_use":
case "agent.mcp_tool_use":
  if (event.evaluated_permission === "ask") {
    await client.beta.sessions.events.send(session.id, {
      events: [{
        type: "user.tool_confirmation",
        tool_use_id: event.id,
        result: (await approve(event)) ? "allow" : "deny",
      }],
    });
  }
  break;
```

Answer `deny` when nobody is watching the run, and never answer `allow` to every paused call.

**Follow-up.** Can I reuse that payload shape to return my custom tool's output?

**Answer.** No, output goes in a different event through the same beta `send` method:

```typescript
await client.beta.sessions.events.send(session.id, {
  events: [{
    type: "user.custom_tool_result",
    custom_tool_use_id: "sevt_abc123",
    content: [{ type: "text", text: "All 42 tests passed." }],
  }],
});
```

Watch the ID field. A `user.tool_confirmation` names the call with `tool_use_id`, and a `user.custom_tool_result` names it with `custom_tool_use_id`. For a custom tool call, both get the same value: the `id` of the `agent.custom_tool_use` event.